**We use Claude Platform on AWS. What changes in a List Memories request there, in terms of host and authentication?**

On Claude Platform on AWS, the beta List Memories call goes to the regional host `aws-external-anthropic.$AWS_REGION.api.aws`, and the request is signed with your AWS credentials through curl's `--aws-sigv4` and `--user` options:

```bash
curl https://aws-external-anthropic.$AWS_REGION.api.aws/v1/memory_stores/$MEMORY_STORE_ID/memories \
    -H 'anthropic-version: 2026-10-21' \
    -H 'anthropic-beta: agent-memory-2026-07-22' \
    --aws-sigv4 "aws:amz:$AWS_REGION:aws-external-anthropic" \
    --user "$AWS_ACCESS_KEY_ID:$AWS_SECRET_ACCESS_KEY" \
    -H "x-amz-security-token: $AWS_SESSION_TOKEN" \
    -H "anthropic-workspace-id: $ANTHROPIC_AWS_WORKSPACE_ID"
```

The session token travels in `x-amz-security-token`, and the workspace ID in `anthropic-workspace-id`. The path `/v1/memory_stores/$MEMORY_STORE_ID/memories` and the `anthropic-version` and `anthropic-beta` values match the request to `api.anthropic.com`, while the signing options take the place of that request's `Authorization: Bearer $ANTHROPIC_API_KEY` header.